**Q: Our Claude Tag sessions use a Bundle, and I want to control which websites they can reach. Is there an API call for that, and does it catch all traffic?**

Yes, the Claude API has a beta endpoint for it, Create Bundle Domain: `POST /v1/organizations/claude_tag/bundles/{bundle_id}/domains`. Each call adds a Bundle Domain, a network rule that allows or blocks requests in the sessions that can use that Bundle.

It does not catch everything. In an Anthropic-hosted environment, the rule does not apply to Claude's fetch tool, nor to API requests and Git operations on GitHub. A block is also not final, because a Bundle attached closer to the channel can override it.

```bash
curl https://api.anthropic.com/v1/organizations/claude_tag/bundles/$BUNDLE_ID/domains \
    -H 'Content-Type: application/json' \
    -H 'anthropic-version: 2026-10-21' \
    -H 'anthropic-beta: experimental-claude-tag-2026-10-21' \
    -H "Authorization: Bearer $ANTHROPIC_API_KEY" \
    -d '{"action": {"type": "allow"}, "match": {"hosts": ["example.com"]}}'
```